A podcast-hosting site measures its show-notes step with a hand-rolled stopwatch, and the closing line of the stopwatch is skipped whenever the Claude request throws. The developer wants the step traced properly, with cleanup that runs on failure too.

OpenTelemetry offers a pattern for wrapping an Anthropic PHP SDK call in an application span, a timed record of one operation. The code gets a tracer from `Globals`, starts the span, activates it to obtain a scope, makes the call in `try`, and detaches the scope and ends the span in `finally`:

```php
use OpenTelemetry\API\Globals;

$tracer = Globals::tracerProvider()->getTracer('my-service');
$span = $tracer->spanBuilder('write_show_notes')->startSpan();
$scope = $span->activate();

try {
    $message = $client->messages->create(
        maxTokens: 1024,
        messages: [['role' => 'user', 'content' => 'Draft the show notes']],
        model: 'claude-opus-5-6',
    );
} finally {
    $scope->detach();
    $span->end();
}
```

The site's span now contains the SDK span, which contains the API span.